A freelance developer finds that the commands in an agent demo do not match the sandbox runtime he installed some time ago, a 0.0.x release. The OpenShell demo for Claude Managed Agents in `anthropics/claude-quickstarts` was tested with NVIDIA OpenShell 0.1.2, and 0.0.x releases have a different CLI. He installs the tested release from NVIDIA's GitHub repository and checks it:

```sh
curl -LsSf https://raw.githubusercontent.com/NVIDIA/OpenShell/v0.1.2/install.sh | OPENSHELL_VERSION=v0.1.2 sh
openshell status     # expect "Status: Connected"
```

The installer adds a system package, using `sudo` on Linux and Homebrew on macOS. It also starts the gateway, the local service that creates sandboxes and keeps their policies and logs. The output to expect from `openshell status` is "Status: Connected".